**Q: My understanding is that safety monitoring doesn't end just because a study is terminated early. Does the clinical-trial-protocol skill agree?**

It does. Anthropic's clinical-trial-protocol skill (anthropics/healthcare repository) says enrolled participants continue safety follow-up after early termination, either per protocol or on an abbreviated schedule. Adverse events are followed to resolution or stabilization, and participants are encouraged to complete a final safety visit.

Data work continues as well. All data up to the termination point are collected, data entry is completed for what is available, and the final database lock is performed. The available data are then analyzed, and a final study report is prepared and submitted to FDA and the IRB (institutional review board). Results are posted on ClinicalTrials.gov per 42 CFR Part 11 if applicable.